**Q: I've got my Google Cloud account set up with Agent Platform access, so I figure I can skip getting a Claude API key for the "Claude on Google Cloud" course. The whole point is going through Google, right?**

Don't skip it. The Claude Academy course "Claude on Google Cloud" lists a Claude API key as a prerequisite in addition to your Google Cloud account. The reason is one specific project: the one in the Model Context Protocol (MCP) section calls the Claude API directly. Your Google Cloud account with Agent Platform access covers working with Claude models through Google Cloud, but you need both the account and the key to meet the course requirements and complete that MCP project.